**Where are the sort options and archived sessions?**

*New to Claude Desktop. My Code tab sidebar is a long list and I see no button for arranging it. I also can't find a session I archived yesterday.*

On the current layout, the control stays hidden until you hover. Move the pointer over a heading in the sidebar's session list and the **Group and sort** icon appears; click it to arrange your sessions.

For the archived one, select **View all** and open the **Archived** tab. If you don't see that tab, open the **Active** menu and choose **Archived** there. These steps apply to the current layout only; the earlier layout uses a **Filter** icon instead.